The person who publishes a fund's investor statements learns that an AI agent will check them first. Her concern is practical: will it change her documents when it finds a difference, and what will she get back?

Under the nav-tieout skill, in the statement-auditor plugin of Anthropic's anthropics/financial-services repository, Claude is told to leave the document alone: "Do not edit the statement — the publisher acts on the flags after review." The output has three parts. Each line of the LP (limited partner) statement gets a pass or fail. The values Claude recomputed from the fund's NAV (net asset value) pack appear alongside the statement's values. A list of flags completes the report. Acting on those flags is her job as publisher, after review. This fits the repository's README, which says every output of its agents is staged for human sign-off.